**Worked example: closing out a SQL injection finding**

Suppose a verified, triaged finding reports a SQL injection at one call site, along with a working proof of concept (PoC), a demonstration that the bug is exploitable. The scenario is hypothetical, while the procedure comes from Anthropic's guide "Using LLMs to secure source code" (May 27, 2026), which describes working with Claude Opus.

The model's first draft changes only the reported call site. The guide warns that models may fix findings this narrowly instead of at the root cause, so the engineer prompts the model to identify and fix the root cause, a simple instruction that the guide says can be effective.

Next comes a variant search at two levels. For the same pattern, the model looks for other call sites or copies of the identical buggy code elsewhere. For the same class, it looks for unrelated SQL injections, because a codebase with one SQL injection vulnerability tends to have more.

The engineer then runs the patch up the ladder of checks, cheapest first. It must compile, and the new tests must pass. The original PoC is re-run and should stop working; if it still fires, the patch is ineffective. The original test suite must still pass, which exposes a broken or over-restrictive patch. Last is the re-attack, done before shipping: a new discovery agent, meaning a model agent that hunts for vulnerabilities, probes the patch as an attacker would to confirm that it is comprehensive. This rung catches incomplete patches.

To close the loop, the validated findings and patches are added to the threat model, the team's statement of what counts as a vulnerability.